**We use Claude Platform on AWS. I assumed I'd retrieve a Message Batch from api.anthropic.com with a Bearer API key like everyone else. Is that how it works?**

On Claude Platform on AWS, the request goes to a regional AWS host and is signed with SigV4 (AWS Signature Version 4) using your AWS credentials:

```bash
curl https://aws-external-anthropic.$AWS_REGION.api.aws/v1/messages/batches/$MESSAGE_BATCH_ID \
    -H 'anthropic-version: 2026-10-21' \
    --aws-sigv4 "aws:amz:$AWS_REGION:aws-external-anthropic" \
    --user "$AWS_ACCESS_KEY_ID:$AWS_SECRET_ACCESS_KEY" \
    -H "x-amz-security-token: $AWS_SESSION_TOKEN" \
    -H "anthropic-workspace-id: $ANTHROPIC_AWS_WORKSPACE_ID"
```

The path, `/v1/messages/batches/$MESSAGE_BATCH_ID`, is the same Retrieve a Message Batch path as on the Claude API. Your region appears in both the hostname and the `--aws-sigv4` string. The access key pair goes in `--user`, the session token in `x-amz-security-token`, and the workspace ID in `anthropic-workspace-id`.